**Comparison: exam-prep, flashcard-review and study-coach in Studytote**

Three skills in the Studytote plugin, which is listed in the Claude plugin marketplace on claude.com, can apply when a student is revising. The plugin's listing gives each a different purpose and a different cue.

| Skill | Purpose | When it is meant to be used |
|---|---|---|
| exam-prep | Builds an exam revision plan and practice questions | A student mentions an upcoming exam, midterm, final or quiz |
| flashcard-review | Runs a spaced-repetition flashcard review | A student says "quiz me", "review my flashcards" or "test me on my cards" |
| study-coach | Describes how to tutor a student with Studytote | A student asks for help with a course, homework, an assignment, an exam, flashcards or a study plan, and the Studytote tools are available |

The first two skills differ in the material they work from. For exam-prep, the inputs are the student's own syllabus, lecture notes and weak topics, and the plan and questions are built out of them. For flashcard-review, the material is the set of cards that the student has already saved, limited to those that are due. Spaced repetition means that cards come back for review at intervals, so a due card is one whose turn has arrived.

The third skill differs in scope. Exams and flashcards both appear among the topics of study-coach, so its range overlaps with the other two, and it extends to courses, homework, assignments and study plans. Of these three descriptions, only the one for study-coach names the availability of the Studytote tools as a condition.